Traffic from ineligible customers and your company's own Claude usage need an AWS account of their own, one that you don't opt in, when you offer zero data retention (ZDR) to customers through Amazon Bedrock. The separation is necessary because opting in applies ZDR to all that an account sends to the models included in AWS's program. Don't assume that this set of models matches your terms, since some models that the terms cover might be missing from the program.